The `_meta` field of a `server/discover` request carries the client's preferred modern protocol version. This applies in the Model Context Protocol (MCP) stdio transport, specification 2026-07-28, when a client probes a server subprocess to detect whether it is modern (per-request metadata) or legacy (`initialize` handshake). The stdio transport has no header layer: request metadata, including the protocol version, travels inline in the JSON-RPC message body under `_meta.io.modelcontextprotocol/*` fields.